**Our roles were built before Chat existed as a toggle. Do I need to go through them all and turn it on?**

No. Chat is enabled by default for all custom roles on Claude Enterprise plans, and that includes roles created before the capability was added. The Chat capability gives access to chat on the web, desktop, and mobile apps.

You only need to act when a role should not have chat. Edit that role in Organization settings > Roles and toggle Chat off. Because a member has a feature when any of their custom roles grants it, someone with a second role that still includes Chat keeps their access.